**Do I have to grep my captured JSON by hand to count the thinking blocks before a preserved-thinking replay?**

No. Run the replay script `drop_block_probe.py` with `--dry-run`:

```text
python3 shared/preserved-thinking-migration/drop_block_probe.py captures/ --dry-run
```

It validates the capture, prints the plan and sends nothing to the Claude API. The output includes how many thinking blocks the probe will replay, which gives you the count of `thinking` blocks in the captured assistant turns. Do this before each replay, because the preserved-thinking check on models such as Claude Fable 5.2 and Sonnet 5.5+ only has something to verify when requests send thinking back. A slice that replays none scores perfectly and proves nothing, while real `/v1/messages` replays are billed.